**What should our database keep for conversations rescued with `"drop_block"`?**

*We persist Claude Fable 5.1 chats and resume them through the Claude API. I figured one successful request with `"drop_block"` repairs a conversation on Anthropic's side, so we store nothing extra.*

Nothing is remembered between requests. `thinking.block_binding.prefix_mismatch_behavior: "drop_block"` tells the API to discard invalid thinking blocks for that one request, so each later request in the affected conversation needs it again, along with the beta header `anthropic-beta: thinking-binding-controls-2026-08-01`.

Save the setting with the conversation record. A stored history still contains the change that invalidated the blocks, even after you deploy corrected code, so a resumed chat needs the setting too. You can stop sending it once the invalid thinking blocks are out of that history.